**Q: Drawing an architecture diagram. What's the hop order for a request through an MCP tunnel, and which boxes go inside our network boundary?**

For an MCP tunnel on Claude Platform (research preview), a request moves in this order:

1. It starts at Anthropic.
2. cloudflared, Cloudflare's open-source tunnel connector, carries the encrypted traffic.
3. The proxy, Anthropic's routing component, receives it.
4. The proxy forwards it to the upstream Model Context Protocol (MCP) server that matches the request's hostname.

Draw cloudflared and the proxy inside your boundary. Together they are called the tunnel stack, and you run both in your own network, even though Anthropic supplies the proxy. Your MCP servers also sit in your private network.